**Q: My setup script runs on every deploy and always sends `enabled` for compliance settings. Will it start failing after the first run because the Compliance API is already on?**

No. With the Claude API's beta Update Compliance Settings endpoint, `POST /v1/organizations/compliance_settings`, a request that sets `state` to the value it already has succeeds, and the resource is left unchanged. Your script can send this body on each deploy:

```json
{
  "state": {
    "type": "enabled"
  }
}
```

When the Compliance API is off, the call turns it on and begins capturing organization activity events. When it is already on, nothing changes. The same rule covers sending `disabled` to an organization whose `state` is already `disabled`.